**Q: As far as I can tell, the only way to get an event onto a calendar in the Zoom Calendar API is the regular insert call. Am I missing anything?**

You're missing two operations. Besides `Insertevent` (POST `/calendars/{calId}/events`), the Calendar reference in the partner-built Zoom plugin from anthropics/knowledge-work-plugins lists an import operation and a quick-add operation. `Importevent` imports an event to the specified calendar, and `Quickaddevent` quick-adds an event to the specified calendar. Both use POST, and both belong to the events tag:

```
POST /calendars/{calId}/events/import     Importevent
POST /calendars/{calId}/events/quickAdd   Quickaddevent
```

The second path is spelled `quickAdd`, with a capital A, while its operation ID `Quickaddevent` uses a lowercase a.